**Choose what the forward proxy inspects** is the step of the forward proxy setup where you start when the tunnel client of a Claude Enterprise MCP tunnel logs `certificate signed by unknown authority`. Follow the setup onward from that step. On reaching **Continue the deployment**, pick the case for a running stack, which is the one that applies when the message comes from the tunnel client's log.